Delivery alerts arrive on time, but Ravi, who manages a warehouse's inbound orders, notices that he still opens each email to copy the parcel's number. He is running the Package Tracking Watcher, a TypeScript listener in the Claude Agent SDK email agent demo that reacts to incoming email. It already includes a helper that finds the number:

```typescript
function extractTrackingNumber(body: string): string | null {
  const patterns = [
    /\b[0-9]{10,}\b/,           // Generic long number
    /\b1Z[A-Z0-9]{16}\b/,       // UPS
    /\b[0-9]{12,22}\b/          // FedEx
  ];

  for (const pattern of patterns) {
    const match = body.match(pattern);
    if (match) return match[0];
  }

  return null;
}
```

The patterns are tried in order, and the first match is returned, or `null` when nothing matches. The handler runs `const trackingNumber = extractTrackingNumber(email.body);` but leaves that value out of its `context.notify` message. Ravi has to add `trackingNumber` to the notification text himself.